The only lawyer at a startup asks two things about her tooling: will it notice new laws by itself, and will it use problems already spotted in earlier launch reviews?

For the reg-gap-analysis skill in the privacy-legal plugin of Anthropic's claude-for-legal repository, the first answer is no. It does not track regulatory changes proactively and runs only when pointed at a change, for example:

```
/privacy-legal:reg-gap-analysis
[paste guidance / reg text]
```

It is the manual version of the analysis. The regulatory-legal plugin, if installed, watches feeds and triggers this analysis automatically when something changes, so that is where proactive monitoring comes from.

The second answer is yes. PIA generation, the drafting of privacy impact assessments, flags privacy policy inconsistencies, and those feed into the gap analysis as known gaps.